**Q: Trying to list all compliance review items in Go, the way I list review cases. What's the method called?**

The Anthropic Go SDK has no list method for compliance review items. Cases can be listed with `client.Beta.Compliance.Review.Cases.List`, but the beta Items service offers only a fetch by ID, `client.Beta.Compliance.Review.Items.Get`. You need an item's ID before you can call it.

```go
var query anthropic.BetaComplianceReviewItemGetParams
item, err := client.Beta.Compliance.Review.Items.Get(ctx, itemID, query)
```

Its arguments are the context, the `itemID` string and an `anthropic.BetaComplianceReviewItemGetParams` value. The request is GET /v1/compliance/review/items/{item_id}, and the method returns one `*anthropic.BetaComplianceReviewItem` along with an error.